An admin who wants each user of the Claude Office add-in to receive their own MCP servers, skills or dynamic configuration has to host a bootstrap endpoint and point the add-in at it. Anthropic provides help with building one: the claude-for-msft-365-install plugin, published in the anthropics/financial-services GitHub repository, includes a command for this job, invoked in a session as `/claude-for-msft-365-install:bootstrap`.